**`go run` in Agent Skills**

`go run` compiles and runs Go packages directly. Because it is built into the `go` command, an Agent Skill that uses it for a one-off command (a package call written in the `SKILL.md` instruction file, with no bundled script) needs no extra tooling beyond Go. The command should be made explicit by pinning a version or by writing `@latest`.

```bash
go run golang.org/x/tools/cmd/goimports@v0.28.0 .
```